Manual agentic loops on the Claude API are recommended over the SDK tool runner (beta) in three situations: human-in-the-loop approval, custom logging and conditional execution. In such a loop, your own code sends each request, runs the tools and returns their results. Two needs that might seem to call for one do not. The runner already covers error interception, by letting you inspect a tool result before it returns to Claude (`generate_tool_call_response()` / `generateToolResponse()`), and result modification, such as adding `cache_control` for prompt caching.